**Which permission does publishing or removing a single skill version need on Claude Platform on AWS? `CreateSkill` and `DeleteSkill`, presumably?**

Neither. Both version operations map to the IAM action `UpdateSkill`:

```text
POST /v1/skills/{id}/versions
DELETE /v1/skills/{id}/versions/{version}
```

This matters when you write deny rules with wildcards. With `aws-external-anthropic:Create*` denied, new versions can still be created, and with `aws-external-anthropic:Delete*` denied, versions can still be deleted. If the goal is to shut off every write route under `/v1/skills`, deny all three actions:

```text
aws-external-anthropic:CreateSkill
aws-external-anthropic:UpdateSkill
aws-external-anthropic:DeleteSkill
```